A question about paying extra popped up while Tomás, a freelance game developer, was working in his terminal, and he closed it without picking an answer. He now wonders which model is handling his code.

What he saw was the Fable usage-credits consent prompt, which Claude Code can show in interactive sessions. Depending on plan and seat tier, Claude Fable models can bill to usage credits instead of the plan's included limits. The prompt offers two choices: continue on Fable using usage credits, or switch to the default model.

Dismissing it has different results depending on when it appeared. If it came up while he was selecting a Fable model with `/model`, he keeps the model he had before. If it came up mid-session, Claude Code either ends the turn or continues it on his default model. Running `/status` shows which model the session is on.